**Starting a fresh backend that launches Claude Managed Agents sessions. API key, or something better?**

Prefer Workload Identity Federation where your setup allows it. For a secure deployment of Claude Managed Agents (beta), the first choice is to have your application authenticate to the Claude API through a Workload Identity Federation rule that is enabled in one workspace only. When that isn't possible, fall back to an API key scoped to one workspace.

Both options share the same boundary: a single workspace. One caution applies if you use Claude Models on Google Cloud (Anthropic managed): learn how access through Google Cloud IAM works there before you count on workspaces to limit access.